A matching pair of identifiers ties a server certificate that you issue for an MCP tunnel in Claude Enterprise to its certificate authority (CA). The CA certificate carries a `SubjectKeyIdentifier`, and the server certificate must carry the matching value in its `AuthorityKeyIdentifier`. A second rule depends on what you include: a server certificate that lists extended key usages needs `serverAuth` among them, in the `ExtendedKeyUsage` extension.